**What cleanup does Claude's refused partial output need before I hand it to the fallback model? A Python function would help.**

It needs two edits: remove blocks of type `tool_use`, and strip trailing whitespace from the final block if that block is text. Then wrap the result as an assistant message:

```python
def continuation(content: list[BetaContentBlock]) -> BetaMessageParam:
    blocks = [block for block in content if block.type != "tool_use"]
    if blocks and blocks[-1].type == "text":
        blocks[-1] = blocks[-1].model_copy(update={"text": blocks[-1].text.rstrip()})
    return {"role": "assistant", "content": blocks}
```

Send `[*messages, continuation(response.content)]` together with the refusal's `fallback_credit_token`. This is the first attempt in recovery for fallback credit, the Claude API beta (`fallback-credit-2026-07-01`) that bills such a retry at cache read prices. Skip it when `stop_details.fallback_has_prefill_claim` is `false`. After a 400 error, resend the original messages with the token.